An engineer investigating an odd request wants one timeline: what the agent was granted, what traffic it sent, and what it was doing in the conversation.

With the openshell-policy reference (anthropics/claude-quickstarts), the key is the Claude Managed Agents session id. The ledger, `state/ledger.jsonl`, holds decisions, grants, promotions, shrinks and dispatches, along with proof results and policy digests. It joins by session id to the OCSF records of network decisions and to session transcripts. The id appears in three places: the OpenShell sandbox's labels, the `unmapped.managed_agents_session_id` field, and the ledger itself.

The join stops at the session. Matching a network event to an individual tool call is not yet possible, so the engineer can establish which session made the request, but the join does not identify which tool call did.